The Admin API, when a program calls it with a Console Admin API key, manages four things in a Claude Console organization: members, invites, workspaces and Developer API keys, which are the keys used to call Claude. One exception applies by default. Sensitive actions, such as inviting members, can be performed only with a token that has the `org:admin` scope, not with the key.